The Governance tiers table in the practice profile template of Anthropic's `ai-governance-legal` plugin sorts AI use cases into three risk tiers, each with a placeholder approval path for the team to fill in. Standard suggests team or department-head approval, with internal productivity tools and assistive drafting as examples. Elevated suggests legal or privacy review, for customer-facing AI, HR use cases and data-heavy tools. High suggests C-suite or board-level approval, for consequential automated decisions, biometric uses and a new AI product launch.